**I copied `max_tokens` from a JSON request into my `ant` command as `--max_tokens`. Is that the right spelling?**

No, the CLI flag uses a hyphen: `--max-tokens`. The underscore form, `max_tokens`, is the field name in the raw JSON body of a Messages API request. For reference, this installs Anthropic's `ant` CLI and sends one message to Claude Opus 5.6 from the terminal:

```bash
curl -fsSL https://platform.claude.com/install/ant.sh | sh

ant messages create \
  --model claude-opus-5-6 \
  --max-tokens 1024 \
  --message '{role: user, content: "Hello, Claude"}'
```

The subcommand is `ant messages create`. `--model` takes the model ID, and `--message` takes the role and the content together in one quoted value.